**OpenAI Agents SDK migration recipe**

The OpenAI Agents SDK migration recipe is a resource for developers who are moving from the OpenAI Agents SDK to the Claude Agent SDK. It takes each primitive of the OpenAI Agents SDK and maps it onto the Claude Agent SDK, and it does so through a single worked example. It addresses a different starting point than the migration from the older Claude Code SDK, which concerns renamed packages and breaking changes.